Rafael works at a retailer that uses Claude through Google Cloud, and he is checking which address and credentials a job check-in from a self-hosted sandbox uses there. On Google Cloud (Anthropic managed), the Record Heartbeat endpoint sits on `claude.googleapis.com`, with the project and workspace in the URL:

```bash
curl https://claude.googleapis.com/v1/projects/$ANTHROPIC_GOOGLE_CLOUD_PROJECT/locations/global/workspaces/$ANTHROPIC_GOOGLE_CLOUD_WORKSPACE_ID/invoke/v1/environments/$ENVIRONMENT_ID/work/$WORK_ID/heartbeat \
    -X POST \
    -H 'Content-Length: 0' \
    -H 'anthropic-version: 2026-10-21' \
    -H 'anthropic-beta: managed-agents-2026-04-01' \
    -H "Authorization: Bearer $(gcloud auth application-default print-access-token)"
```

The location segment is `global`, and the usual endpoint path follows `/invoke`. The bearer token comes from `gcloud auth application-default print-access-token`, and the POST has no body. Recording a heartbeat maintains the lease on the work item. Rafael does not need to invoke the endpoint directly, since the pre-built environment worker in the SDKs and CLI does so automatically.